**Why `403 user_profile_not_billable` for a customer who shows as Linked?**

*We enabled `disable_operator_only_auth`. Now some service account calls return this 403, but the customer looks fine.*

That setting stops your operator service account from billing Linked billing customers on its own. A request carrying only the service account's credential and setting `bill_to: "user_profile"` for a linked customer is refused with `403 user_profile_not_billable`. Send such requests with the customer's own OAuth access token.

The customer's status stays **Linked**, so the status won't reveal the problem. Monitor your logs for this error.

The service account keeps its other roles: managing user profiles and sending requests that you pay for. All of this is Claude Platform OAuth beta behavior.